**Q: I've switched Claude Code to Claude Platform on AWS. Now I run `/login` and sign in with my claude.ai subscription like usual, correct?**

Not on this provider. For Claude Platform on AWS, the `/login` and `/logout` commands don't sign you into a claude.ai subscription. Authentication runs through one of two things: your AWS credentials, which Claude Code uses to sign requests with SigV4, or a workspace API key set as `ANTHROPIC_AWS_API_KEY`. The `/login` menu still has one use here. If you have configured the `awsAuthRefresh` setting with your AWS login command, the menu lets you refresh AWS credentials through **3rd-party platform**, then **Claude Platform on AWS · refresh credentials**.